Twenty minutes before an introductory call, Priya usually has a dozen browser tabs open on the prospect's company and no clear idea of what matters. She sells scheduling software, and her home-made routine is to skim everything and scribble three bullet points on a sticky note.

Account research is one of the example tasks for Claude Cowork, the product for handing work off to Claude and reviewing the results later. The task produces a one-page brief on what changed at the account and where the seller fits. Sales teams can use Cowork to research any account before the first call. Priya briefs Claude on the company ahead of time, steps away, and reads the single page when she returns. A 15-minute tutorial, "Using Claude Cowork for sales: research any account before the first call," covers this use.